To prepare for a customer renewal, OpusClip's revenue team wants a structured brief covering four things: a health scorecard, a risk assessment, pricing options, and call prep scripts. Anthropic's case study says the brief arrives within minutes of supplying three files that Claude Code asks for in a checklist, namely a contract PDF, a screenshot of the admin dashboard, and a user export CSV. The team-built skill that does this is started with one command:

```
/renewal-analysis
```